PR Review Toolkit, a Claude marketplace plugin for reviewing pull requests, gives each of its six agents a single area of code quality to examine. The six areas are comment accuracy, test coverage, error handling, type design, code guidelines, and simplification opportunities.